An open science advocate is preparing a talk on whether biologists are sharing more manuscripts early and whether anyone reads them. He needs trends for the platform as a whole, and a list of individual papers will not help.

Two tools in Claude's bioRxiv connector, which accesses the bioRxiv and medRxiv preprint servers, supply such numbers. `get_content_statistics` and `get_usage_statistics` provide platform-wide metrics over time, covering submission volumes, cumulative growth, abstract views, full-text views and PDF downloads. Submission volumes and cumulative growth speak to his first question, and the view and download counts speak to the second. After connecting bioRxiv in Claude, he can use a prompt such as "Analyze preprint submission trends and usage statistics for platform growth over time". On his slides he should label the figures as platform-wide.